**Claude admin or Slack admin for a silent `@Claude`**

The Claude admin manages an organization's Claude account at claude.ai, and the Slack admin administers Slack. For Claude Tag, which one you contact depends on how far the silence extends. First check that the Claude app is installed, that Claude is in the channel, and that Claude Tag is on there. If `@Claude` still gets no reaction or reply in one channel, go to the Claude admin. Silence across a whole workspace or a whole Enterprise Grid goes to the Slack admin.